``but no `web_search` tool was provided`` appears in a 400 `invalid_request_error` from the Claude Messages API when a follow-up request's `tools` no longer defines web search while its call waits behind client tool calls. A second mistake in that follow-up, content placed after the `tool_result` blocks, yields ``was found without a corresponding `web_search_tool_result` block``, or `only tool_result blocks are allowed` with programmatic tool calling. These wordings are for web search, and other server tools put different names in them.